**Q: Only the professor can generate the end-of-semester handoff memos in the Claude for Law School Clinics plugin, right?**

No. In the legal-clinic plugin of Anthropic's claude-for-legal repository, the memos come from the `/legal-clinic:semester-handoff` command, and two kinds of people run it. The professor can run it, and departing students can run it too, on their own cases. The intended timing is roughly 1–2 weeks before the semester ends. Running the command outputs a handoff memo for each case, meaning a document that passes the case to the next student, along with a summary.